Nonprofit staff using a grant-finding assistant complain that broad questions, such as "every arts grant open in our region," sometimes produce an answer that stops partway. The app enables `web_search` on the Claude API and displays whatever comes back as final.

The field to inspect is `stop_reason`. Web search is a server-executed tool: Anthropic runs it in an internal loop where Claude searches, reads, and searches again as needed. That loop has an iteration limit. When Claude is still iterating at the moment the cap is reached, the response carries `stop_reason: "pause_turn"` instead of `"end_turn"`.

A paused turn signals that the work isn't complete, so the app shouldn't present it as the finished grant list. It should branch on the stop reason, and on `"pause_turn"` re-send the conversation, paused response included, so Claude can carry on with the research.